Claude Models on Google Cloud (Anthropic managed) exposes the beta Update Work Item endpoint, which patches a work item's metadata, under `claude.googleapis.com`. The URL names the Google Cloud project, the `global` location and the workspace before `/invoke/v1/environments/...`. Authentication is a bearer token printed by `gcloud`:

```bash
curl https://claude.googleapis.com/v1/projects/$ANTHROPIC_GOOGLE_CLOUD_PROJECT/locations/global/workspaces/$ANTHROPIC_GOOGLE_CLOUD_WORKSPACE_ID/invoke/v1/environments/$ENVIRONMENT_ID/work/$WORK_ID \
    -H 'Content-Type: application/json' \
    -H 'anthropic-version: 2026-10-21' \
    -H 'anthropic-beta: managed-agents-2026-04-01' \
    -H "Authorization: Bearer $(gcloud auth application-default print-access-token)" \
    -d '{
          "metadata": {
            "foo": "string"
          }
        }'
```